**Three assumptions that break a run tracker**

A progress display for dynamic workflow runs in Claude Managed Agents (beta) goes wrong under three assumptions. The first is that a run pauses only once; it can pause and resume repeatedly. The second is that running always comes first; a run launched by an in-flight model request during a budget pause might report idle before anything else. The third is that a pause always finishes with a resume; a run can end while paused, and that ending finishes the pause too. Handle `workflow_run.status_running`, `workflow_run.status_idle` and `workflow_run.status_ended` with these cases in mind.